**First object just landed under `safeguards-data/slab/`. Green light for real traffic?**

Not yet. Wait 10 more minutes and keep sending only test requests with no sensitive data. Anthropic's servers don't all pick up a change to customer-owned storage at once, so until that wait ends, the workspace's Sealed Safety Data might go to Anthropic-managed storage.

The full check for Enterprise Frontier Safeguards (EFS, in beta) is to send test requests until new objects arrive under `slab/` or `safeguards-data/slab/` in your bucket, and then add those 10 minutes.

The check has one blind spot. If another workspace already sends data to the same bucket, new objects don't show that this workspace's change took effect. In that case, ask your Anthropic account team before you send real traffic.